Only after the primary owner creates a key in claude.ai, with the matching scopes, can a Claude Enterprise organization script its analytics, role-based access control (RBAC) or spend limits. An `sk-ant-admin` Admin API key is the wrong credential for that work. Current Anthropic SDK releases expose the endpoints under `client.beta.organization` as `.analytics` (the Claude Enterprise Analytics API), `.rbac_groups`, `.rbac_roles` and `.spend_limits`. When the script needs to read custom roles, the key should carry the `read:members` scope.